Before anything gets installed, a data analyst attending Agent Battle wonders which settings he really has to type into his terminal. Agent Battle is the Claude Managed Agents workshop in anthropics/cwc-workshops where an agent plays Minecraft, and its `/cwc-setup` Claude Code command starts with this very check:

```bash
for v in PARTICIPANT MINECRAFT_EULA; do
  if [ -z "${!v:-}" ]; then echo "MISSING: $v"; else echo "OK: $v"; fi
done
```

Two environment variables are required. `PARTICIPANT` is any unique name he picks, and `MINECRAFT_EULA` records his acceptance of the Minecraft license agreement. If either is missing, Claude is instructed to stop, say what to export, and go no further until both are set. `ANTHROPIC_API_KEY`, his own key from console.anthropic.com, is optional when his environment already has SDK OAuth or workload-identity auth.